Skipping the CSV upload for an HR report becomes possible when an HRIS, or HR information system, is connected: Claude is then instructed to fetch live headcount, tenure, department and level data. Sharing depends on a different condition, because a connected chat tool prompts Claude to offer posting the report summary in a relevant channel. Both instructions, tied to the placeholders `~~HRIS` and `~~chat`, come from people-report, a skill in Anthropic's human-resources plugin in the knowledge-work-plugins repository.